A consultant is assembling a briefing on where AI-driven programming is heading, and his client asks how much weight to put on the vendor forecast he included. He needs to say where it came from and how firm it is.

The forecast is Anthropic's 2026 Agentic Coding Trends Report. Inspired by Anthropic's own experiences working with customers, it identifies eight trends that Anthropic predicted would define agentic coding, meaning software work carried out by AI agents, in 2026. The report states its limits: the predictions "reflect what we're seeing with customers today, not certainties about tomorrow." Anthropic offered them as a framework for thinking about the year ahead, acknowledging that the future would bring surprises.

So he can tell the client that the eight trends are drawn from customer experience and are meant as a framework for thinking rather than as guarantees.